During prototyping on the Claude API, a newsletter agent waited for approval before every call to its MCP server's tools. Deployed on Amazon Bedrock, some of those calls went ahead with no prompt. The developer had never configured approvals in either place.

The cause is the default permission policy in Claude Managed Agents (beta), the rule that governs which tool calls can run. In the Claude API, MCP toolsets default to `always_ask`, so each call waits for approval. On Amazon Bedrock, an agent toolset or MCP toolset that a request sends with no permission policy gets `auto`, or `always_ask` where `auto` isn't available. Under `auto`, the server determines whether to allow a call, deny it or ask.

To require approval for every call, set `always_ask` explicitly in the agent's `tools` configuration. Running sessions keep their original configuration unless that session's tools are updated.